Marta manages a community theater and wants to watch a live camera feed of the loading dock, with a notification sent to her team's system when something happens there.

The VideoDB plugin in the Claude marketplace has a skill for this called screen-recorder. It handles screen recording and live video. It connects cameras or live streams over RTSP, RTMP or HLS, which are common streaming protocols. It monitors events and sends webhook alerts, which are automatic messages delivered to another system.

The skill's description carries a condition: it covers recording "with prior notice and consent from affected people." For Marta, that means the crew, volunteers and delivery drivers who would appear on the feed must be told beforehand and must agree before she connects the camera through the screen-recorder skill.